A lawyer comparing notes with a friend finds that the friend gets asked which matter a contract question is for, while he, working in-house, never sees that prompt.

The difference is a setting read by the escalation-flagger skill in Anthropic's commercial-legal plugin (anthropics/claude-for-legal). The skill checks `## Matter workspaces` in the practice-level CLAUDE.md, the team's practice profile. Matter workspaces keep separate context and folders per matter. If `Enabled` is `✗`, the default for in-house users, the skill uses practice-level context and the matter machinery stays invisible. If workspaces are enabled and no matter is active, the skill has Claude ask:

```
Which matter is this for? Run `/commercial-legal:matter-workspace switch <slug>` or say `practice-level`.
```

The friend either switches to a matter by its slug or answers `practice-level`.